# Questions Owners Ask About Claude Cowork Capabilities

These answers are for owners on Team and Enterprise plans whose members still have **Chat** and **Cowork** as separate options.

**Do I have to choose a single browser for Cowork?**
No. Claude can open websites in a browser built into the desktop app, or in a member's own Chrome through Claude in Chrome. You can allow either one, allow both, or leave both disabled.

**A member steers a Cowork session from a phone. What does the website see?**
It sees traffic that looks like it comes from the member's computer. Cowork's browser traffic originates on the machine where the desktop app runs, and that holds even when the session is directed from web or mobile.

**If browsing works, does computer use work too?**
Not in tasks started with the **Cowork** option, where computer use doesn't work. Its requirements are covered in *Set up computer use for Team and Enterprise plans*.

**I turned off Start new tasks in "Automatically approve" mode. Why did some things stay the same?**
Automatically approve is the mode in which Claude continues without asking about each step, and this setting in **Organization settings > Capabilities** governs whether new chats and tasks can begin in it. Switching it off has two limits. Scheduled tasks aren't touched, and neither are members who have already picked a mode. Members also remain able to switch within any session. The control that takes the mode out of members' selectors is a different one, **Allow "Automatically approve" mode**, on the same settings page.